**Q: Is the memory in a Claude Code project just the same auto memory my local sessions use? And can I edit what's in it?**

They're separate. In Claude Code Projects (public beta), project memory is a set of notes Claude keeps about that project, such as requirements, decisions, and pitfalls, stored as files. It's distinct from the auto memory of your local sessions.

To change it, ask Claude in the project conversation or in any cloud thread to remember something or to forget it, for example "Remember that we decided to keep the v1 endpoint." To inspect it, open **Project settings > Memory**, where you can read the files and delete any of them except `MEMORY.md`. Memory has to be on in claude.ai for Claude to read and save these notes.